All of an agent's slow jobs have finished, and nothing is left to wait for. Can the next Claude Messages API request drop the tool that Claude uses for waiting? Not while `messages` still includes a result marked `status: "running"` or a late result, meaning a follow-up `tool_result` for a call that was answered that way. Under async tools, either kind of block obliges the request to have the wait tool, type `wait_20261101`, declared in `tools`.